A platform engineer has Claude Code building container artifacts and switching Kubernetes contexts. Under the sandbox, the build can't write to `/tmp/build` and `kubectl` can't update her kubeconfig. She also has a PostgreSQL password file in her home directory that these commands never need.

All three needs fit in Claude Code's `sandbox.filesystem` setting, which controls the paths that sandboxed commands can read and write. In `settings.json`:

```json
{
  "sandbox": {
    "filesystem": {
      "allowWrite": ["/tmp/build", "~/.kube"],
      "denyRead": ["~/.pgpass"]
    }
  }
}
```

The `allowWrite` array opens the build directory and the kubeconfig directory for writing. The `denyRead` array hides the PostgreSQL password file, which matters because sandboxed commands can read most of the filesystem by default. `/tmp/build` is an absolute path, and `~/.kube` resolves to `$HOME/.kube`. The tools stay inside the sandbox throughout.